`COMPOSE_PROJECT_NAME` in `.env` is where the final step of a no-gap change to a Claude Enterprise MCP tunnel on Docker Compose records the name of the new project. `OLD` and `NEW` hold the first and second project names. The command stops the first project's tunnel client, removes that project, deletes any earlier `COMPOSE_PROJECT_NAME` line, appends the new one, and unsets both variables:

```bash
docker compose -p "${OLD:?}" stop tunnel-client && docker compose -p "${OLD:?}" down &&
  sed -i."${NEW:?}" '/^COMPOSE_PROJECT_NAME=/d' .env && rm ".env.$NEW" &&
  printf '\nCOMPOSE_PROJECT_NAME=%s\n' "$NEW" >> .env && unset OLD NEW
```

Running `docker compose ps` afterward shows the containers of the new project.